**Does max_tokens matter for the compaction summary?**

*My bot gives short replies, so I keep `max_tokens` low. That only limits the visible answer, right? I've just enabled threshold compaction.*

That assumption no longer holds once threshold compaction is on. In this beta Claude API feature (edit `compact_20260112`, header `compact-2026-01-12`), the Messages API writes a summary of older context when input tokens reach your trigger, and the request's `max_tokens` caps that summary as well as the reply. A value sized for brief answers may leave too little space for a long summary. Set it with the summary in mind: Anthropic's Python examples for `claude-opus-5-6` pass `max_tokens=16000` to `client.beta.messages.create`, even though their prompts ask for brief responses.